**Q: What behavior does claude-for-legal expect from contributors?**

The Code of Conduct of Anthropic's anthropics/claude-for-legal repository on GitHub names five expected behaviors:

1. Use welcoming and inclusive language.
2. Respect differing viewpoints and experiences.
3. Accept constructive criticism gracefully.
4. Focus on what is best for the community and the project.
5. Show empathy toward other community members.

As an example, a contributor whose pull request draws a constructive critique is expected to take the feedback gracefully, and the reviewer is expected to word it inclusively and to respect a differing viewpoint.